Step 4 of the alts-brief skill, in Anthropic's Claude for Financial Advisors plugin, lists five flags that surface what needs an advisor's attention in a household's alternative investments (alts). They are cash needed for upcoming capital calls, alts % vs. the target in the investment policy statement (IPS), concentration, unfunded concentration, and stale as-of data. The skill describes these flags as "the point of the brief", as opposed to the data tables assembled before them.